A front-end developer at a hospitality group is building an internal dashboard that shows how Claude Tag is set up in each hotel's Slack workspace. She needs to know which rows to draw and which values are nested.

Get Slack Workspace, the beta Claude API endpoint at `GET /v1/organizations/claude_tag/slack_workspaces/{id}`, returns a `settings` object. Its example response has six members:

```json
"settings": {
  "enabled": true,
  "environment_id": "environment_id",
  "guest_policy": { "type": "allow" },
  "instructions": "instructions",
  "model": "model",
  "reply_mode": { "type": "automatic" }
}
```

In this example `enabled` is a boolean, and `environment_id`, `instructions` and `model` are strings. Both `guest_policy` and `reply_mode` are objects, so the dashboard reads their `type` field. Without `include_inherited=true`, a setting not set on the workspace is null and inherited, so her rows should allow for null.